No attestation is ended and no result is saved when a tool checks an organization's security controls over the API, but the check is not invisible. One activity of type `compliance_api_accessed` gets recorded, as long as the request clears the key, scope, and version checks with no query parameter attached and is made with either a parent-organization key or a single-organization key on Claude Enterprise. This is how the Compliance API's Security posture endpoint behaves:

```bash
curl --fail-with-body -sS \
  "https://api.anthropic.com/v1/compliance/organizations/91012d09-e48b-438e-a489-1bebfd8fa6f9/security_posture" \
  -H "x-api-key: $ANTHROPIC_COMPLIANCE_ACCESS_KEY" \
  -H "anthropic-version: 2026-10-21"
```